# Parents, children and gaps in an async tools trace

An OpenTelemetry trace is a tree of spans. Each span records a stretch of time and can have a parent. Claude Managed Agents, in beta under the header `managed-agents-2026-04-01`, supports OpenTelemetry spans in sessions with async tools. The tree has a shape that is worth learning before reading one.

**The turn span measures running time.** Its name suggests one span for each turn, but its boundary is a status. One turn span covers one period of `running`. When a turn goes idle at `requires_action` and later runs again, the turn has had more than one such period, so it has more than one turn span. The number of turn spans in a trace can therefore be higher than the number of turns.

**A call's span hangs from a turn span.** When the API runs a call, the span for that call is a child of the turn span in which the call runs. Since a single turn may own several turn spans, two calls from the same turn can have different parents. A call's span can also overlap model requests in time, so a trace in which both are active at the same moment is valid.

**The script is missing from the tree.** In a session with async tools, scripts make calls and produce output that the agent reads. A script has no span, though. No script node sits between a turn span and the spans of the calls that the API runs, and a search of the trace for the script itself finds nothing.

| Item | Place in the trace |
| --- | --- |
| One period of `running` | One turn span |
| A call that the API runs | Child of the turn span it runs in |
| A script | No span |